The `tools` field of `agent_with_overrides`, the form that alters an agent's configuration for one Claude Managed Agents session, can be cleared with `null` or `[]`, subject to one condition. If the session's effective `skills` is non-empty, the request returns a 400 error. Effective here means the skills the session ends up with, whether inherited from the agent or set by the override. The reason is that skills require the `read` tool.